Sourcegraph, a code intelligence company, automated much of its feedback process with Claude. Anthropic's case study says this freed employees to focus on high-value tasks and to act on insights quickly, which increased overall productivity. The study also reports that Claude created a feedback loop between community input and product development, a cycle that it says keeps Sourcegraph's products evolving in line with user needs and expectations.